**Q: The service we call from Claude Tag uses HTTP Basic with an API key as the username and a blank password. Is a blank password allowed, and can I read the values back later?**

A blank password is fine. A Claude Tag Bundle credential with `auth.type` of `"basic"` sends a username and password by HTTP Basic authentication. The `username` must be 1 to 512 bytes. The `password` can be up to 8,192 bytes and can be empty. The API never returns either value, so keep your own copy.

With the Claude API's beta Update Bundle Credential endpoint, this object replaces the whole stored `auth` of an existing `basic` credential:

```json
{
  "auth": {
    "type": "basic",
    "username": "your-api-key",
    "password": ""
  }
}
```